A student can begin a conversation with Claude on a laptop and pick it up later on a phone. The reverse also works, as does moving between a browser and the installed desktop application. This is possible because Claude synchronizes conversations across its web, desktop and mobile platforms for users of Claude for Education, the plan accessed through a university-sponsored account.